**Review cases in the beta Compliance API: three endpoints**

The Claude platform's beta Compliance API exposes review cases through three endpoints, one for listing, one for reading and one for answering.

```
GET  /v1/compliance/review/cases
GET  /v1/compliance/review/cases/{case_id}
POST /v1/compliance/review/cases/{case_id}/respond
```

The first, List Review Cases, covers every organization that the API key can reach. Its default order puts the newest cases first, and it returns open and closed cases together unless `status` is set. The second, Get Review Case, takes a `case_id` in the path and reads that one case.

A case holds `transcripts`. Each `BetaComplianceReviewTranscript` is one flagged message of the case. A caller states a conclusion on a single message with a `BetaComplianceReviewVerdictParam`, which carries a `determination` of `"violation"` or `"no_violation"` and an `item_id` string. That string is the `item_id` of one of the case's `transcripts`, so it ties the verdict to a specific message.

Respond to Review Case, the third endpoint, sends the caller's conclusion on the case. This step is final: a response closes the case, and a closed case can't be reopened.

The status of a case has the type `BetaComplianceReviewCaseStatus`, which takes one of two shapes, `BetaComplianceReviewCaseOpen` or `BetaComplianceReviewCaseClosed`. A separate object, `BetaComplianceReviewCaseCloseReason`, says why a review case closed.